**Q: With Zoom's React Native wrapper, I can leave `zoomAccessToken` out when the host starts the meeting, right? Name and meeting number should be enough.**

No. According to the React Native start-meeting example in the Zoom partner-built plugin (in Anthropic's knowledge-work-plugins repository on GitHub), `zoomAccessToken` "is required for host start in wrapper validation." The wrapper here is the `@zoom/meetingsdk-react-native` package, and its validation expects that field when you start a meeting as host. The value it takes is a token called a ZAK, which you pass to `zoom.startMeeting` next to `userName` and `meetingNumber`:

```tsx
const zoom = useZoom();

await zoom.startMeeting({
  userName: 'host-name',
  meetingNumber: '123456789',
  zoomAccessToken: '<ZAK>',
});
```

`useZoom` is the hook imported from that package, and `'<ZAK>'` marks where your actual token goes.